**How does the Customer.io plugin hook Claude up to Customer.io? Is it a third-party workaround?**

It is not a workaround. The Customer.io plugin, which is listed in the Claude marketplace at claude.com/marketplace/plugins/customer-io, connects Claude to Customer.io through the official Customer.io MCP connector. The listing puts it this way: "Connect Claude to Customer.io with the official MCP connector." That connection is what the plugin's listed uses build on, including work with automations, segments and profiles in Customer.io Journeys and drafting emails in Customer.io Design Studio.